A retail shelf-audit app drew accurate boxes around products for months. After the team switched Claude models, every box drifted, and no error appeared.

The app maps Claude's pixel coordinates back to the original photo by first calculating the size Claude resized it to. That calculation depends on the model's resolution tier, which sets a maximum edge length and a maximum count of visual tokens (one token per 28x28 pixel patch). The Python sizing code still carried the old tier's numbers, so it recovered wrong dimensions and silently shifted every point.

Pass the limits of the model actually called:

- Standard tier: `max_edge=1568`, `max_tokens=1568`
- High-resolution tier: `max_edge=2576`, `max_tokens=4784`

The gap is real: a 1920×1080 image is downsized to 1456x819 on a standard-tier model but fits unchanged within the high-resolution tier.